`AnthropicUnauthorizedException` handles a 401 in the Claude C# SDK, and `AnthropicForbiddenException` handles a 403. They live in the `Anthropic.Exceptions` namespace with six more 4xx classes:

- `AnthropicBadRequestException`: 400
- `AnthropicNotFoundException`: 404
- `AnthropicConflictException`: 409
- `AnthropicContentTooLargeException`: 413
- `AnthropicUnprocessableEntityException`: 422
- `AnthropicRateLimitException`: 429

`Anthropic4xxException` covers every 4xx response. Because a class also catches its subclasses, the narrower class goes first when both appear in one `try` block.